# How a Skill Is Laid Out and Loaded, According to skill-creator

The skill-creator skill, part of the skill-creator plugin in Anthropic's GitHub repository anthropics/claude-plugins-official, includes a writing guide that defines a skill as a directory. Only one file is mandatory: SKILL.md. It opens with YAML frontmatter, in which `name` and `description` are required, and continues with Markdown instructions. Three optional folders of bundled resources can sit beside it. `scripts/` holds executable code for deterministic or repetitive tasks, `references/` holds documents loaded into context as needed, and `assets/` holds files used in output, such as templates, icons and fonts.

That layout matches a three-level loading system the guide calls progressive disclosure. The first level is metadata, meaning the name and description, about 100 words, and it is always in context. The second is the body of SKILL.md, which enters context whenever the skill triggers and is ideally under 500 lines. The third is the bundled resources, which have no size limit and load only as needed; scripts can execute without being loaded at all. The guide calls these counts approximate and allows going longer if needed.

Several practices follow. When SKILL.md approaches 500 lines, the author should add another layer of hierarchy, with clear pointers telling the model where to go next. Files should be referenced clearly from SKILL.md with guidance on when to read them, and any reference file longer than 300 lines should include a table of contents.

Skills that cover several domains or frameworks should be organized by variant. The guide's illustration is a `cloud-deploy/` skill whose SKILL.md contains the workflow and the selection logic, while `references/aws.md`, `references/gcp.md` and `references/azure.md` each cover one variant. The aim is that Claude reads only the reference file relevant to the task.